**I exported `GITLAB_TOKEN`, but Claude Code still shows no merge request badge. Why?**

An exported token alone won't do it: when checking status, Claude Code ignores `glab`'s token environment variables, `GITLAB_TOKEN` included. The `MR !N` footer badge needs three things:

- Claude Code v2.1.234 or later
- a repository remote pointing at gitlab.com or your self-managed GitLab instance
- the `glab` CLI on your `PATH`, authenticated with:

```bash
glab auth login
```

Claude Code looks for `glab` and its login only once per session. After installing `glab` or logging in, restart Claude Code so it picks up the change.